**Q: I've always added `[1m]` to the model name to get the big context window in Claude Code. Do I still need it with newer models, and what about on Bedrock?**

For the newer models, that habit is out of date. In Claude Code, Fable models, Sonnet 5 and later, Haiku 5.5, and Opus 4.7 and later run with the 1 million token context window by default, with no `[1m]` suffix required. This also holds for sessions on Amazon Bedrock, Google Cloud's Agent Platform, Microsoft Foundry, and the Claude apps gateway.

The suffix still matters for Opus 4.6 and Sonnet 4.6, which reach 1M only through their `[1m]` variant. To run the default-1M models at 200K instead, set `CLAUDE_CODE_DISABLE_1M_CONTEXT=1`.